**Razorpay plugin: payment and order tools**

The Razorpay plugin for Claude has three payment tools and three order tools, which are the first six entries in the tool list of its marketplace listing. The payment tools come first below, followed by the order tools.

```
fetch_payment
fetch_all_payments
fetch_payment_card_details

fetch_order
fetch_all_orders
fetch_order_payments
```